`type`, `skill_id` and `version` are the three fields that specify an Anthropic-provided Skill in the Claude Cookbook notebook "Claude Skills for financial applications" (October 15, 2025). The `type` field holds `"anthropic"`, `skill_id` names the Skill, and `version` is set to `"latest"`. The object goes inside a list, even when only one Skill is requested. In Python, the Excel Skill looks like this:

```python
[{"type": "anthropic", "skill_id": "xlsx", "version": "latest"}]
```